Every Monday, Dmitri's director asks how the company's helpdesk connector is doing inside Claude. Dmitri has been answering with numbers pieced together by a log-parsing script he wrote in an afternoon.

Because the helpdesk MCP server is published in the Claude directory, the developer portal at claude.ai/directory/manage already reports on it. The server's **Overview** and **Usage** tabs show a health badge, topline usage numbers, an error breakdown, and usage by product and by tool. These appear once the server is published. Dmitri should mention two caveats in his weekly note: the metrics are in beta and can lag by up to 24 hours because they're computed daily, and they measure only traffic from Claude, so they can differ from what his own logs record.